**Q: Team plan admin here. I can't find a "Claude Tag version" setting anywhere, just one Respond in channels switch. How do I migrate from the old Claude in Slack?**

You don't need to. A Team plan organization that has the single **Respond in channels** switch has no **Claude Tag version** controls, and it has nothing to migrate from the earlier Claude in Slack app.

Elsewhere, **Claude Tag version** is the setting that moves a Slack workspace or channel from Legacy (the earlier Claude in Slack) to New (Claude Tag). Its absence in your organization is expected, so you can skip the migration steps. The exception depends on having that single switch, and it isn't a statement about every Team plan organization.